**Code review: correcting a release in the MCP Registry**

*Pull request summary:* "Version 1.0.0 of our server went to the MCP Registry with wrong metadata. I fixed `server.json`, left the version at 1.0.0, and added about 6,000 bytes of build details under `_meta.io.modelcontextprotocol.registry/publisher-provided`. This cleanup command hides the bad entry:"

```bash
mcp-publisher status --status deleted --all-versions --message "No longer maintained" \
  io.github.my-username/my-server
```

**Comment 1: the version string must change.** In the MCP Registry, the Model Context Protocol service that is currently in preview, version metadata is immutable once published, much as on npm. The published 1.0.0 entry cannot be edited. An update means submitting a new `server.json` with a unique version string, so please use one we have not published, such as 1.0.1.

**Comment 2: the location is right, but the payload is too large.** Custom metadata under `_meta.io.modelcontextprotocol.registry/publisher-provided` is preserved on publishing, and it exists for details specific to a publisher's own process, so build details fit there. The limit is 4KB, or 4096 bytes of JSON, and exceeding it makes publishing fail. Roughly 6,000 bytes is over, so trim the content before merging.

**Comment 3: the cleanup command is too broad.** The `--all-versions` flag marks every version as `deleted`, and we want to retire only the faulty one. Drop the flag and pass the version after the server name:

```bash
mcp-publisher status --status deleted --message "No longer maintained" \
  io.github.my-username/my-server 1.0.0
```

*Verdict:* changes requested on all three points.